**Do access tokens avoid the limited sandbox restrictions?**

*Our sandbox code authenticates with a Claude API access token, not an API key. Exempt?*

No. The Claude API restrictions on cloud sandboxes with `limited` networking in Claude Managed Agents (beta) extend beyond API keys. Claude API access tokens can fail on the restricted calls, and so can other Claude credentials. When you audit sandbox code, include every kind of Claude credential it uses. Using a token from another Claude organization in sandbox code is one of the affected cases, just like using that organization's key. The remedy is also the same: move the restricted calls out of the sandbox, or, if one can't move, check whether you can trust the organization that owns the credential.